**Q: Any small checks the merchant agent should make when describing a promotion? Weekdays, below-floor items?**

Both are covered in the pricing-promotions skill of Anthropic's anthropics/commerce-agents repository, in its rules for promotions and date-bound moves. Claude is told to take weekday names from the dates the tools returned, and to give the dates alone when unsure which weekday applies. It is also told to point out in the reply any included item that the promotion would sell under its floor. The floor is the item's minimum price, and the `min_price_basis` field says whether it is the item's cost or a store rule.